A solo founder with a sleep journal app has run out of ideas for reaching new people beyond posting on social media. The growth story of Respiro, an iOS stress management app built by Kostiantyn Vlasenko with Claude Code, shows a channel that runs through professionals.

As Anthropic's May 1, 2026 profile recounts, Claude suggested a strategy that Vlasenko said he would never have thought of: reaching out to psychologists and mindfulness practitioners who could recommend Respiro to their clients. Vlasenko tried it, and practitioners started recommending the app. The suggestion came as part of wider Claude-assisted marketing for Respiro, which began as Vlasenko's entry in the Built With Opus 4.6 Claude Code Hackathon; Claude also wrote his blog posts and helped him create TikToks.